**Calls to `claude-opus-5-6` on Google managed Claude come back 403. I figured it was IAM, but the role looks right. What else?**

Read the error message. If it contains `requires data sharing`, the cause is the data sharing setting. On Claude Models on Google Cloud (Google managed), requests to Claude Opus 5.6 get a 403 until data sharing is turned on. Data sharing is how this model's 30-day data retention requirement is met, and it lets Anthropic access your prompts to the model and its responses.

One group is exempt: projects that have been approved to use Claude Opus 5.6 with zero data retention. Otherwise, enable data sharing, which includes a configuration request for each location you call, such as `global` or `us`.